# Describing a network rule for a Claude Tag Bundle

A network rule for a Claude Tag Bundle, known as a Bundle Domain, answers two questions: which requests it covers and what happens to them. When you create one with the beta Claude API endpoint `POST /v1/organizations/claude_tag/bundles/{bundle_id}/domains`, the first answer goes in `match`, an object with `hosts` plus optional `methods`, `path_patterns` and `ports`. The second answer goes in `action`, whose `type` is `"allow"` to let requests pass or `"block"` to refuse them.

```json
{
  "action": {"type": "allow"},
  "match": {
    "hosts": ["example.com"],
    "methods": ["GET"],
    "path_patterns": ["^/docs(/|$)"],
    "ports": [443]
  }
}
```